**Building an archive request for a vault or a secret**

To archive something in the secret storage of Claude Managed Agents (beta), take the URL that identifies it, add `/archive`, and send a `POST`. Starting from a vault gives `POST /v1/vaults/{vault_id}/archive`, known as ArchiveVault. Starting from a credential, one secret within a vault, gives `POST /v1/vaults/{vault_id}/credentials/{credential_id}/archive`, known as ArchiveCredential. The suffix matters, since a `POST` to either path without it is an update.